**Scenario: a database migration spread over three agent sessions**

An engineer builds an agent on the Claude API with `claude-opus-5-6` to migrate a service to a new database schema. The job is too long for one sitting, so she enables the memory tool, which is available on Claude 4 and later models and keeps files between conversations. Every request carries this entry in `tools`:

```json
{"type": "memory_20250818", "name": "memory"}
```

**Monday.** Before starting, Claude checks its memory directory automatically and finds nothing. While working, it records the tables it has finished and the naming decisions in files under `/memories`.

**Wednesday.** A fresh conversation starts. Because it sends the same `tools` entry and her handler serves the same store, it continues from Monday's memory. Claude reads its notes and picks up the earlier work. This is the first use case for the tool: maintaining project context across multiple agent sessions. The engineer rejects one index design, and Claude stores her feedback.

**Friday.** She assigns a different group of tables. The saved feedback is there to read and apply, which illustrates the second use case: carrying lessons from past interactions, decisions, and feedback into new tasks. The notes have meanwhile grown into a small knowledge base, the third use case.

Friday's prompt did not need Monday's and Wednesday's findings pasted into it. Claude pulled them from files on demand, a pattern called just-in-time context retrieval. It keeps the active context on the current task and stops a long-running session from overwhelming the context window.